Replit Agent 4 sessions are backed by the broader stack of Google Cloud's Agent Platform, as described in Anthropic's Replit case study. That stack provides instant deployment to Cloud Run, Cloud SQL databases that are provisioned automatically, BigQuery integration for analytics and global delivery through Google's CDN. The platform's security infrastructure lets Agent 4 handle sensitive codebases and credentials for enterprise customers.